**`VideoCanvasManager::UnsubscribeAll()`**

`UnsubscribeAll()` tears down every video in the Zoom plugin's Windows Video SDK example. It starts with the local user: the self canvas is unsubscribed, the self window destroyed, and both pointers reset to `nullptr`.

```cpp
if (m_selfCanvas && m_selfVideoWindow) {
    m_selfCanvas->unSubscribeWithView(m_selfVideoWindow);
    DestroyVideoWindow(m_selfVideoWindow);
    m_selfVideoWindow = nullptr;
    m_selfCanvas = nullptr;
}
```

Remote users come next. The method calls `unSubscribeWithView` for every remote canvas, and only afterward destroys all remote windows and clears the maps `m_userCanvases` and `m_userWindows`.